**Compaction summarizes the conversation, so that covers what my agent needs to remember next week too, right?**

No. Compaction operates within a session on the Claude API. For state that must persist across sessions rather than just within one conversation, use memory.

With memory, Claude reads and writes files in a memory directory, `/memories`. What it saves there survives process restarts, so notes about a migration's progress written today are available to a session that starts next week.

Memory is a client-side tool: Anthropic defines its name, schema and usage pattern, while your harness (the application code that executes tool calls) runs it. You implement the storage backend that holds the files.